**Q: My product only displays final answers. To keep Claude's reasoning text out of responses on an always-on-thinking model, I have to disable thinking somehow, right?**

You don't need to. Claude models with thinking always on omit the thinking text by default, so hiding it takes no extra setting. Disabling isn't available on them anyway: the Claude API answers `thinking: {"type": "disabled"}` on an always-on model with a 400 `invalid_request_error`. Leave the `thinking` field out of the request (the field is `Thinking` in C# and Go), and the model uses adaptive thinking with the text omitted. If you also care about cost or latency, that's a separate control, and you handle it by lowering the effort level in `output_config.effort`.